**Blocking messages from other Claude Desktop sessions**

A session can turn away messages sent by other sessions in Claude Desktop's Code tab, because Claude Code tests every one against the receiving session's inbound controls. That check happens whether or not the receiver has cross-session messaging, a separate feature; versions earlier than v2.1.234 discarded all such messages when the receiver lacked it. To have them dropped, with the refusal reported to the Claude desktop app, use the value `refuse` in the receiving session for `crossSessionInbound`.